`ANTHROPIC_API_KEY` takes a different value than its name suggests when the `ant` CLI targets a self-hosted Claude Managed Agents Docker Compose stack. It must contain the server API key, saved in `.env` as `CMA_SERVER__API_KEY`, and not your Claude API key. From the directory that holds `.env`, run:

```bash
export ANTHROPIC_BASE_URL=http://127.0.0.1:8400
export ANTHROPIC_API_KEY=$(grep '^CMA_SERVER__API_KEY=' .env | cut -d= -f2)
```

Choose a terminal where you won't run `docker compose up`, since Compose would pass both variables to the server and the server would call itself.